**Seeing which certificates a tunnel has**

Finding out what certificates belong to a particular tunnel takes a GET request to the tunnel's certificates path, with no certificate ID on the end:

```http
GET /v1/tunnels/{tunnel_id}/certificates
anthropic-beta: mcp-tunnels-2026-06-22
```

That header must accompany the request, since the endpoint is part of Anthropic's Tunnels API, a research preview open to change with no deprecation period. The operation's name is List Tunnel Certificates.